**Q: Network admin here, not a developer. Which Anthropic services are getting new certificates, and who has to do anything about it?**

Three services were named in the December 18, 2026 announcement: the Claude API, the Claude Console, and claude.ai. Their TLS certificates were moving to P-384 keys.

Most clients need no changes. Two setups were called out as exceptions:

- **Certificate pinning.** If anything on your network pins Anthropic's certificates, check those pins.
- **TLS 1.2 without P-384.** A client or proxy in this state needs either TLS 1.3 (the recommended choice) or P-384 enabled, and Anthropic said to do that right away.

The same announcement said that the Claude API will require TLS 1.3 in the future, which is a further reason to prefer that option.